# Spec: a session monitor that doesn't mislead its users

This spec covers a dashboard for Claude Managed Agents (beta) sessions with async tools, and lists what each panel may and may not claim.

## Status badge

Show `running` without implying that the model is generating text. A thread holds that status while it consults an advisor model, and a message can wait for the advice. It also holds it for the length of an MCP Task (an MCP call that can exceed the usual MCP tool time limit), so runtime accrues during the wait.

## MCP call rows

Render MCP Tasks with the same row as other MCP tool calls, because their events are the same. Mark a row finished on `agent.mcp_tool_result`, which comes when the call ends. Never suggest that the agent knows how far a task has gotten: it can't see progress, even when the MCP server reports some.

## Action queue

Calls that wait on the developer go here. A subagent's waiting call reaches the primary thread's stream right away, but a server-written result for it lands on the subagent's stream. If the call is denied or the server closes it, an error copy appears on the primary stream too, possibly ahead of the call's event. Offer no "start" action for a call that already has a result. An archived subagent thread might produce no copy.

## Subagent panel

Don't flag a missing final reply as a fault while the subagent's turn is still going, since that reply waits for the turn to end. Earlier messages are possible. One extra model request may be the server's single reminder to a subagent that read a script's output and went quiet.

## Advisor and evaluation threads

Omit async-tool widgets for these, as async tools apply to neither an advisor's thread nor an outcome evaluation's thread.